**Community needs behind URL mode elicitation**

URL mode elicitation, introduced to the Model Context Protocol (MCP) by proposal SEP-1036 (created 2025-07-22, Final), lets a server send the user to a URL for an interaction that bypasses the MCP client. According to the proposal, it answers four needs that the community identified:

- Secure credential collection without exposure to the client
- External authorization patterns separate from MCP authorization
- Support for payment and subscription flows
- Clear security boundaries and trust models

SEP-1036 is kept as a historical record, so later protocol changes are found in the current specification.